**Briefing: cloud platform clients in the Anthropic SDK for Rust**

In the `anthropic` crate, each cloud platform is a module under `platforms` with its own `Client`, behind a cargo feature. The CLAUDE.md file of anthropics/anthropic-sdk-rust gives these clients several rules, most of them shared across the Claude SDKs.

**Credentials.** A platform client never sends a first-party credential to the platform's host. The first-party credentials named are `ANTHROPIC_API_KEY`, `ANTHROPIC_AUTH_TOKEN` and a profile. The Rust error rules protect secrets in output too: `Debug` and `Display` never show a credential. The same rules say that library code doesn't panic on what the environment, the network or the API gives it, and that a message describes what happened in lower case, with no full stop.

**Request translation.** A platform client may move `model` into the URL, and `anthropic_version` and `anthropic_beta` into the body. This protocol translation is classed as mapping, not as rewriting the request.

**Duplication.** Every platform client resolves credentials and translates requests for itself, which makes the clients copies of one another.

**Unserved resources.** When a platform doesn't serve a resource, there are two accepted outcomes. The resource is left off the client's type, or using it fails with an error that says so.

**Model IDs in examples.** Examples in general use a current model ID or the generated constant for one. Bedrock examples use an inference-profile model ID, which has a `global.` prefix or a regional prefix such as `us.`.